While debugging an odd answer from a tutoring app, Mei lists her sessions and looks for the details of the agent behind one of them. All she finds is two values:

```json
"agent": {
  "id": "agent_011CZkYpogX7uDKUyvBTophP",
  "version": 1
}
```

Nothing is broken. In a response from List Sessions for Claude Managed Agents on Amazon Bedrock (`GET /anthropic/v1/sessions`, beta), the `agent` field contains only the `id` and the `version` of the agent that the session was created from. Those two values are enough to group sessions by agent or to see which version produced each one. A session also has its own copy of the agent, and the list does not include it. To read that copy, Mei retrieves the individual session.